**Q: Claude Code, QuickDesign CLI already installed. Will the skill nudge me to switch to MCP?**

It shouldn't. The quickdesign skill tells Claude not to push MCP on Claude Code users. When someone is clearly working in Claude Code with the QuickDesign CLI installed, the skill treats the CLI path as the faster and richer option. The tool count is its evidence: the CLI covers all 25 tools, while Phase 1 of QuickDesign's remote MCP server ships only 10. Phase 1 is the first stage of the MCP rollout and holds read-mostly tools. The skill reserves the MCP suggestion for cases such as users on claude.ai, in a browser, or unwilling to install anything.